To register a Google Cloud Storage bucket and activate it from Rust code, your program calls Claude Platform's Admin API, so the SDK's Admin API methods have to be turned on first. This applies to scripted setup of customer-owned storage, the Enterprise Frontier Safeguards (beta) option that places Sealed Safety Data in a bucket you create. One Cargo command does the job:

```bash
cargo add anthropic --features admin
```

The crate is `anthropic`, and the feature that the command enables in the Anthropic Rust SDK is named `admin`.